**Foundry user. Plan: extract figures from slide images with the Messages API now, then move the same logic into Claude Managed Agents next quarter. Any gotchas?**

Step one is fine. Microsoft Foundry offers Claude vision through the Messages API for all models, and no Foundry-specific restriction on image source type or size is noted. That sets it apart from Amazon Bedrock, for example, where images must be base64 and at most 5 MB encoded in the Messages API.

Step two is the gotcha. Microsoft Foundry has no Managed Agents entry for vision. The platforms that list image input for Claude Managed Agents are the Claude API, Claude Platform on AWS, Claude Models on Google Cloud (Anthropic managed), and Amazon Bedrock (base64 sources only), so plan that phase around one of them.